**Writing our onboarding guide: what auth advice goes in the Terraform chapter?** We manage Claude API resources with the Anthropic Terraform provider. Engineers run it by hand while developing, and a nightly job runs it unattended. I'd like one short rule to give them.

Choose the method by who is running Terraform. The nightly job counts as automation, so it should use Workload Identity Federation, which authenticates a workload through its identity token. An engineer at a terminal should use the profile that `ant auth login` creates. Put one step ahead of both in your guide: look up the scope that the managed resources need before anyone sets up a credential. Organization resources, for instance, call for `org:admin`, while a `workspace:developer` credential can manage only resources inside its workspace.